# Design note: handling several authorization servers in an MCP client

**Context.** Under the Model Context Protocol (MCP) specification, version 2026-07-28, an MCP server publishes an OAuth 2.0 Protected Resource Metadata document (RFC 9728). Its `authorization_servers` field is required and holds at least one entry, and it can hold more. Our client has to behave correctly when it does.

**Decision 1: selection happens in the client.** The specification makes the MCP client responsible for picking among the listed servers. Our selection logic follows RFC 9728 Section 7.6, "Authorization Servers".

**Decision 2: registration state is stored per authorization server.** Every entry in `authorization_servers` is an independent OAuth 2.0 authorization server, and a client identifier is unique to the server that issued it (RFC 6749 Section 2.2). Clients must maintain separate client credentials and tokens for each one, and must not assume that credentials accepted by one will be accepted by another.

*Rejected alternative:* one credential record per MCP server. If a single MCP server lists two authorization servers, that layout would present the first server's client identifier to the second.

**Decision 3: metadata is checked before use.** After fetching an authorization server's metadata document, we validate it according to RFC 8414 Section 3.3 or OpenID Connect Discovery Section 4.3. The `issuer` value inside must be identical to the issuer identifier from which we constructed the well-known URL, and a mismatch means the metadata must not be used. Our test case: a document served from `https://attacker.example/.well-known/oauth-authorization-server` that contains `"issuer": "https://honest.example"` has to be rejected.